**Q: We already collect OpenTelemetry traces across our .NET backend. How do I get the calls to Claude on Vertex AI to show up there too?**

The Anthropic C# SDK's Anthropic.Vertex package gained native support for OpenTelemetry tracing in version 0.6.0, released on 2026-10-14. The SDK produces spans, the individual timed operations that make up a trace, and your application receives them once you add the SDK's source to your tracer provider. The source name to add is:

```text
com.anthropic.sdk.csharp*
```

Keep the trailing asterisk exactly as shown. If no spans arrive, confirm that your Anthropic.Vertex version includes the 0.6.0 feature and that tracing has not been disabled through `OpenTelemetry = false` on the client or `ANTHROPIC_OPEN_TELEMETRY=false`.